How can a scientist get an AI's help with analysis while keeping sensitive data unshared? How can they request an answer that displays its code, assumptions and sources so that it can be checked? And once an entire workflow has been handed off, how do they test whether the output deserves trust? Claude Academy teaches all three skills in its course AI Fluency for Scientists (beta).